**Decision guide: how many permission prompts should Claude Code show in a dev container?**

Claude Code's permission prompts let you review tool calls before they run. A team that runs Claude Code in a dev container, an isolated Docker environment shared by every engineer, can change that in three ways.

*You want fewer interruptions and still want safety checks.* Choose auto mode. A classifier reviews actions before they run, so the number of prompts drops without the checks being disabled. Consider it before reaching for the bypass flag.

*You want a session that runs unattended.* Pass `--dangerously-skip-permissions`. A dev container makes this workable because Claude Code runs there as a non-root user and command execution stays inside the container. Confirm that `remoteUser` is a non-root account, since the CLI refuses the flag under root. Accept what remains exposed: every file in the bind-mounted workspace can be changed and shows up directly on your host, and anything permitted by the container's network policy is reachable. Restrict outbound traffic alongside the flag, and use it only on trusted repositories, because the container does not prevent a malicious project from exfiltrating what is accessible inside, including the credentials stored in `~/.claude`.

*You administer Claude Code and want nobody to bypass prompts.* Set `permissions.disableBypassPermissionsMode` to `"disable"` in managed settings, the organization policy that Claude Code applies at the highest precedence when it reads `/etc/claude-code/managed-settings.json` on Linux. Engineers are then prevented from using `--dangerously-skip-permissions` at all.

| Goal | Choice |
| - | - |
| Fewer prompts, checks kept | Auto mode |
| Unattended run | `--dangerously-skip-permissions`, non-root, with egress limits |
| Bypass forbidden | `permissions.disableBypassPermissionsMode` set to `"disable"` |